**No "tab opened" message**

Adding a line of confirmation text after opening a tab does not fit the result format of the Claude API's browser use tool (`browser_toolset_20260801`). A successful call that opens, switches, closes or lists tabs returns one block of tab state and nothing else. Clicks, reads and every other action work the other way round: text or an image, with tab state as an optional addition. The block is named `browser_state`, and the four strict members are `new_tab`, `switch_tab`, `close_tab` and `list_tabs`.